**Agents that make teams more effective without replacing them**

Making existing teams more effective, without replacing team members, is what customers consistently say one AI agent platform does, according to its marketing head. The same executive called Claude pivotal in making the company's agents feel more human, more helpful and more trustworthy. He is Everett Butler, Head of Marketing at Lindy, quoted in Anthropic's case study of the company, which adopted Claude Sonnet 3.5 as its default model.